**Q: Synthetic test cases for prompts: only useful for evals?**

Evaluation is one of two benefits listed in the Claude Cookbook notebook "Generate synthetic test data for your prompt template" (August 16, 2024). The first is prompt evaluation: you fill your template's `{{variable}}` placeholders with generated values and see how Claude performs on realistic examples. The second is prompt improvement with multishot examples, which means giving Claude example input/output pairs. The realistic inputs that the notebook generates can serve as the input side of those pairs, so the same generated data supports both checking a prompt and making it better.